A product marketer at an accounting software company knows his product belongs to a well-established market. Inventing a new label makes no sense, but he still has to decide how to compete.

Anthropic's marketing plugin, through its competitive-brief skill, describes three strategies for staying inside an existing category. Reframing the category means changing how buyers evaluate it so that the evaluation favors your strengths. Winning the category means competing directly on the recognized criteria and out-executing rivals. Niching within the category means owning a specific segment, use case or audience.

For the marketer, each suggests a different plan. If buyers judge products on criteria that overlook his strengths, he could reframe. If his product does well on the criteria buyers already use, he could aim to win outright. If it suits one group especially well, such as independent bookkeepers, he could own that niche.